**`/imessage:access allow` in Claude Code**

`/imessage:access allow` adds a contact, by handle, to the sender allowlist of Claude Code's iMessage channel plugin, which requires macOS and is in research preview. The allowlist decides whose direct messages reach your session. A handle is a phone number in `+country` format or an Apple ID email such as `user@example.com`:

```
/imessage:access allow +15551234567
```

You don't need the command for yourself, since texting yourself bypasses the allowlist automatically. This differs from the Telegram and Discord plugins, which build their lists through pairing codes.